`awaiting_approval` is one of the four `status` values in the claude-for-manufacturing plugin's quality register record, alongside `blocked`, `open` and `closed`. It marks a row whose NCR (nonconformance report) is not yet `approved`. On the Quality Register page, the dashboard rebuilt from all rows, such a row is counted in *awaiting approval* and not in *open*. The row itself shows the draft state.